**`ant messages create --stream`**

This command form creates a Message through the Claude Messages API from the `ant` CLI and streams the response, so it is delivered incrementally. The `--stream` flag sits beside the usual options for the model, the token limit and the message. The example targets Claude Opus 5.6 with a limit of 1024 tokens:

```bash
ant messages create --stream \
  --model claude-opus-5-6 \
  --max-tokens 1024 \
  --message '{role: user, content: "Hello"}'
```